**Limit reset in Claude**

A limit reset is an offer that Anthropic gives occasionally to eligible Claude plans. Using one restores usage, and what comes back depends on the type of reset shown in the offer. There are three types: the five-hour reset, the weekly reset, and the Fable limit reset. The first refills the five-hour session limit, the second refills the weekly usage limit, and the third returns weekly usage spent on Fable models and fully refills the five-hour limit on accounts that have one.